Explicitness, weighted at 25%, is the second ranking factor in the discover-brand source ranking of Tribe AI's Brand Voice plugin. Under it, sources that explicitly define brand voice outrank those that merely demonstrate it. Explicit brand instructions ("Our voice is...") score 1.0, documented tone guidelines ("Emails should be...") score 0.7, implicit patterns in templates or examples score 0.4, and voice inferred from conversational patterns scores 0.2.